Jun saved his deck-building conversation as a Claude skill, a stored set of instructions for one task, and named it territory-review. The next review is three months away, and he doesn't want to discover a problem the night before it.

He runs a skill by typing / followed by its name in a chat. To test it once now, he opens a new chat in his territory project, the Claude project that holds his stage definitions and past decks, and types:

```text
/territory-review
```

He names the same quarter he just covered and compares the new deck with the original. Matching the quarter is what makes the comparison meaningful. When the next quarter ends, he types /territory-review in the project again and names the new quarter.